**Which sent Managed Agents events come back already timestamped**

Most events sent to a session in Claude Managed Agents, which is in beta, show a `null` value for `processed_at` while earlier events are ahead of them, and get a timestamp when their processing finishes. A `user.message` follows that rule. A small group is handled the moment it is received, so the echoed copy has its `processed_at` filled in from the start. Those exceptions are `user.tool_result`, `user.custom_tool_result` and `user.define_outcome`.